**Q: MCP elicitation, pick several from a list of plain strings, no separate labels. Which schema?**

That is `UntitledMultiSelectEnumSchema`, defined in SEP-1330 (a Final MCP proposal created 2025-08-11). Its `type` is `"array"`. The fields `title`, `description`, `minItems` and `maxItems` are optional, while `items` is required and lists the plain string values in `enum`. In TypeScript:

```typescript
export type UntitledMultiSelectEnumSchema = {
  type: "array";
  title?: string;
  description?: string;
  minItems?: number;
  maxItems?: number;
  items: {
    type: "string";
    enum: string[];
  };
};
```

It fits when the values are already fine for display, since no value carries a display title. SEP-1330 is a historical record of the design as accepted, and the current MCP specification holds the authoritative requirements.